Claude Opus 5.6 and Claude Sonnet 5.6 deliver a streamed thinking summary at a specific moment: it arrives only when its thinking block finishes. This applies to Claude API requests that opt in to summaries, which in the Python SDK means passing `thinking={"type": "adaptive", "display": "summarized"}`. On these two models, streaming code should not expect summary text while the block is still open.